Seventeen advanced Agent Skills for Microsoft Clarity (MSFT) insights come packaged together in one plugin on the Claude marketplace at claude.com. The bundled skills include clarity-content-insight-depth, for reading metrics on articles, and clarity-data-export-window-limit, for Data Export API results. The plugin that holds all 17 is named Clarity Insights Skills - Automations.app.